A backend engineer keeps seeing her AI features slow down at busy hours and wants a way to keep response times steady when one provider endpoint is under load. Tidio, which runs its Lyro customer service agent on Claude, built a solution to API capacity challenges that Anthropic's customer story describes. Tidio implemented a dynamic routing system that automatically selects between two ways of reaching Claude: the native Anthropic API and Google Cloud's Vertex AI. The choice is based on performance metrics from the past 30 minutes. Tidio says this ensures optimal response times. The engineer can see the pattern: keep two routes available, measure how each has performed over a recent 30-minute window, and let that data pick the route automatically.